`/web-setup` in the Claude Code CLI normally asks you to confirm sending your GitHub CLI (`gh`) token to your Claude account so cloud sessions can use GitHub. When it succeeds, Claude Code prints the line below and opens claude.ai/code in your browser:

```text
Connected as <your-github-username>
```

There is one exception in Claude Code v2.1.349 or later. If your saved `gh` token renews every few hours, the prompt is skipped and a page opens where you connect GitHub instead.